**Picking a way to switch models in Claude Code**

What you need from a model change decides which Claude Code method fits. To swap models right now, in a session that is already open in Claude Desktop or a terminal, type `/model`. To run one terminal session on a particular model as a one-time choice, launch it with the `--model` flag, as in `claude --model claude-sonnet-5-5`. To make a preferred model the permanent default for future terminal sessions, export the `ANTHROPIC_MODEL` environment variable in your shell config file. These are the three methods that Claude Code offers.